A developer building a contract review tool has an agent that splits a batch of leases across many workers. Her dashboard turns green whenever a batch ends, including batches that were cancelled halfway.

Her agent uses dynamic workflows in Claude Managed Agents (beta, header `managed-agents-2026-04-01`), where a workflow run coordinates work with many pieces. A run's last status event is `workflow_run.status_ended`, and the handler should switch on `result.type` before anything else:

- `completed`: the workflow finished. It is no sign that the work passed.
- `stopped`: the agent stopped the run or the session was archived. The event doesn't say which.
- `error`: the run couldn't finish.

The cancelled batches carry this result:

```json
{"type": "stopped"}
```

More values can be added to the set, so the handler needs a default branch that treats an unknown `result.type` as a run that ended some other way.